`contact-card`, a skill in MakeBox AI's Contact Manager for GoHighLevel plugin for Claude, shows everything about one GoHighLevel contact on one page. That page contains the contact's details, tags, owner, notes, tasks, visits, deals and last message. The skill can also add a note, which it does after approval.